# Design note: network failure handling for a multi-cloud Resumable Messages client

**Context.** Our client will enable Resumable Messages on Claude Platform with the beta header `resumption-2026-10-08`. The feature issues resumption tokens, which a resuming request sends to continue an unfinished turn.

**Deployment targets.** The feature is in beta everywhere it is offered: Microsoft Foundry, Claude Models on Google Cloud (Anthropic managed and Google managed), Claude Platform on AWS, Amazon Bedrock, Amazon Bedrock (bedrock-runtime) and the Claude API. Two limits shape the AWS path. A bedrock-runtime integration has to call InvokeModel, since Converse is excluded. AWS GovCloud is excluded for both Amazon Bedrock and bedrock-runtime.

**Decision 1: track whether a request is the first of its turn.** The token comes only at the end of a response. If the connection drops during a turn's first request, the client holds nothing to resume with, and it follows the error recovery approach for streaming messages.

**Decision 2: keep the token while a resuming request is in flight.** The client needs it again whenever one of these happens:

- a 429 error
- a 5xx error, which includes a 529 with the code `resumption_token_check_unavailable`
- an `error` event in the stream
- a response that never arrives

In all four cases the client sends the request again with the same token.

**Decision 3: separate the stop handlers.** The existing client follows stop handling written for other features. For requests that enable Resumable Messages, the feature's own fixes replace those steps for the same stop, so these requests are routed to their own handler.